An engineer supporting the legal team listed the launch tracker in `.mcp.json` and expected a checkmark beside it. When the `product-legal` plugin of anthropics/claude-for-legal probed its integrations, the tracker showed ⚪ instead. That follows from the rules in the `cold-start-interview` skill. Claude is told to report ✓ only if an MCP tool call actually succeeded. A connector that is configured but untested gets ⚪, along with a one-line how-to for confirming it. The skill forbids reporting ✓ on the basis of `.mcp.json` declarations alone, because that "misleads users into thinking something is wired up when it isn't." The engineer can follow the one-line how-to and then run `/product-legal:cold-start-interview --check-integrations` to probe again.